`.claude/agents/` is the directory where subagent definitions go, according to the subagent templates reference of the claude-automation-recommender skill in Anthropic's claude-code-setup plugin. Subagents are specialized Claude instances that run in parallel, and each one has its own Markdown file there. The reference shows this layout with three agents:

```
.claude/
└── agents/
    ├── code-reviewer.md
    ├── security-reviewer.md
    └── test-writer.md
```